**I'll ask for a read-only key to test Claude Enterprise project tags, then have write access added once it works. Any problem with that?**

There is one: a scope can't be added to an Admin API key after the key exists. Work out everything the job will do and request it all at the start.

- `read:project_tags` covers `GET` requests.
- `write:project_tags` covers `POST` requests.
- `read:analytics` is needed if you plan to get project IDs from the Analytics API.

The credential for these beta endpoints is an Enterprise Admin API key. Your primary owner creates it in claude.ai, and it has to be made in the organization that holds the projects you intend to tag.